**Disabled our key. Can Anthropic still read the protected data?**

I'm new to this. On Claude Platform we got customer-managed keys through Enterprise Frontier Safeguards, which is in beta. Someone disabled the key in Azure Key Vault. What state is our data in now?

**Answer:** Once the key stops working, Anthropic can't decrypt anything that key protects. A customer-managed key (CMEK) is the key in your own key management service that Anthropic uses to encrypt a workspace's data, and Anthropic loses the ability to decrypt within about an hour of your disabling it. That lasts until you re-enable the key or, if access was revoked, restore Anthropic's access to it. Revoking or disabling doesn't delete data, and it doesn't undo reads that already happened. A small set of records also stays outside your key.